**Claude Team plan: how it was introduced in 2024**

The Team plan for Claude was described as new in Anthropic's notice about the Consumer Terms of Service update that took effect on May 1, 2024. Anthropic aimed it at businesses looking to raise their productivity. According to that notice, the plan helped those businesses collaborate with Claude. It was mentioned alongside the availability of Claude as an iOS app.